"Which one is the cheap one, and how much more is the next step up?" asks the owner of a wedding-planning app that drafts vendor inquiry emails. Her developer needs a price ladder for Anthropic's latest Claude models.

From lowest to highest base price per million tokens (MTok):

| Model | Input / MTok | Output / MTok |
| :-- | :-- | :-- |
| Claude Haiku 5.5 | From $0.10 | From $0.50 |
| Claude Sonnet 5.6 | $2 | $10 |
| Claude Opus 5.6 | $4 | $20 |
| Claude Fable 5.2 | $8 | $40 |

Above Sonnet 5.6, each step doubles the price. The Haiku 5.5 figures are starting prices.

Requests sent through the Batch API are 50% off these base prices. If the app batches its weekly vendor follow-ups on Claude Sonnet 5.6, they cost $1 per million input tokens and $5 per million output tokens.